After a year on the Claude API, a subtitling studio is moving its workloads to Microsoft Foundry. Its glossary assistant relies on Claude saving term choices between sessions, and the developer fears that this ability is experimental or missing on the new platform.

The feature in question is the memory tool, one of the Anthropic-provided tools, and it is stable on every platform listed for it:

- Claude API
- Amazon Bedrock
- Amazon Bedrock (bedrock-runtime)
- Claude Platform on AWS
- Claude Models on Google Cloud (Anthropic managed)
- Claude Models on Google Cloud (Google managed)
- Microsoft Foundry

The tool itself requires no beta header, although the SDK helpers and tool runners for it live in each SDK's beta namespace. Being Anthropic-provided, it needs no input schema, so `{"type": "memory_20250818", "name": "memory"}` is the whole configuration. The glossary files stay in the studio's own storage, because the tool is client-side.